**An agent loop branch for the rare enforcement stop**

Add a branch to your agent loop that throws the whole response away and executes no tool from it. It will seldom be taken. With `strict: true` tools on the Claude API (models later than Claude 5.5), a call may violate its JSON Schema or refer to a client tool the request never listed, and in rare cases the response stops because of it. The stop reason that selects this branch is `schema_enforcement_failed`.